`report:read` and `report:master` are the two Zoom report scopes listed in the scopes reference of the Zoom plugin for Claude, a partner-built plugin in anthropics/knowledge-work-plugins. Scopes are permissions requested during OAuth authorization. `report:read` allows an app to view reports and analytics, and `report:master` provides full report access. Their admin versions, which cover all users in the account, are `report:read:admin` and `report:master:admin`.